"I want help finding the broken cells, but I don't want numbers moving before I've seen why," says Tomasz, who prepares quarterly reserves for an appointed actuary's review. Until now he has checked every formula by hand for that reason.

The reserve review workflow from Claude Academy keeps the decision with him. In a Claude Cowork conversation, Claude reads the reserve workbook, validates its formulas and flags anomalies, such as development factors that look off against the prior period. Tomasz, not Claude, signs off on the reserves. He sets that order in the prompt by listing the review steps and closing with this line:

```
Show me the flags before I touch anything.
```

He then reads the flags first, and only afterward takes them into Claude for Excel to fix the workbook.